**Q: A workflow run is already going and I forgot to cap spending. Can I attach a budget to the session now?**

No. In Claude Managed Agents (beta), a session budget has to be set when the session is created, and an existing session can't be given one. For future sessions, the budget caps the session's spend, including workflow runs (the background programs that run many agents). The amount is expressed in cents, so "500" means $5.

When a session hits its budget, its runs pause. Raising or removing the budget resumes the runs that the budget paused, with one exception: a run that an interrupt also paused doesn't resume from the budget change.